Tamarac and MoneyGuide are named together in a partner statement on Anthropic's Claude for Financial Advisors page. According to that partner, bringing Claude together with the two "means an advisor can understand certain elements of a household or a financial plan in the time it takes to ask." The claim covers certain elements of a household or plan, not all of them.